**Q: Since Claude already has revenue and gross profit in hand during data collection, I figured the S&P Global earnings preview skill works out margins at that point. Doesn't it?**

It doesn't. In Phase 5, Financial Data Collection, the `earnings-preview-single` skill from the partner-built S&P Global plugin in Anthropic's `anthropics/financial-services` repository has Claude write raw data only. Its instruction reads: "Do NOT calculate margins or growth rates yet." Those calculations are deferred to Phase 6, Verification & Calculations. There Claude reads the intermediate files back, including `/tmp/earnings-preview/financials.csv`, and derives metrics such as gross margin, operating margin and revenue year-over-year growth from the saved data rather than from compressed conversation context.